`.backend(...)` on `AnthropicOkHttpClient.builder()` is the Java SDK method that receives the Amazon Bedrock configuration. Given `BedrockMantleBackend.fromEnv()`, from the class `com.anthropic.bedrock.backends.BedrockMantleBackend`, the builder produces an `AnthropicClient` that targets the `bedrock-mantle` endpoint. Requests are then assembled with `MessageCreateParams.builder()`, here for Claude Opus 5.5, whose model ID carries the `anthropic.` prefix.

```java
AnthropicClient client = AnthropicOkHttpClient.builder()
    .backend(BedrockMantleBackend.fromEnv())
    .build();

Message message = client.messages().create(
    MessageCreateParams.builder()
        .model("anthropic.claude-opus-5-5")
        .maxTokens(1024)
        .addUserMessage("Hello, Claude")
        .build()
);
```